A developer at a wholesale bakery has built an agent that drafts weekly orders, and every Monday it has forgotten which cafés want rye and which skip deliveries on holidays. She wants those notes to carry over from one run to the next.

In Claude Managed Agents, that job belongs to a memory store. The cma-primitives.md inventory in Anthropic's launch-your-agent repository describes memory stores as workspace-scoped collections of text documents that survive across sessions, a session being one running agent instance. Without a store, every session starts fresh, which is why her agent forgets.

She creates the store with a `name` and a `description`. The description deserves care, because it is shown to the agent. The new store gets an ID prefixed `memstore_…`, and she seeds it by calling `memories.create` with a `path` and `content` for each note.